**Q: A rep has no row for one week in my Common Room analytics results, and my team shows up as several rows. Is the data broken?**

Neither is a fault. According to the manager-report skill in the Common Room plugin, a missing rep, week or segment row in `commonroom_query_analytics` results means 0. The `team` rows are each rep's own team, so sub-teams appear as separate rows, and the skill has Claude roll them up if the manager thinks of them as one team.

An invalid query looks different. On a 400 error, the message names the allowed combination, and the skill tells Claude to fix the query and retry once.